**`workspaces.members.list()` shows explicit members only**

`client.beta.organization.workspaces.members.list()` is the Admin API call, in the Anthropic Python SDK (`anthropic>=1.1.0`, admin credential), that lists who holds a role in a given workspace of a Claude Console organization. Organization admins and billing users are left out of the result, since they are implicit members of every workspace. All other users need an explicit workspace role, such as `workspace_user`, `workspace_developer`, or `workspace_admin`.

```python
members = list(client.beta.organization.workspaces.members.list(workspace.id))
for m in members:
    print(f"  {m.user_id} {m.workspace_role}")
```